`client.organization.serviceAccounts` is the TypeScript SDK's accessor for Workload Identity Federation (WIF) service accounts in the Claude Admin API, the non-human identities that federated tokens act as. Other Anthropic SDKs spell the same accessor in their own style:

| Language | Accessor |
| --- | --- |
| Python | `client.organization.service_accounts` |
| C#, Go | `client.Organization.ServiceAccounts` |
| Java | `client.organization().serviceAccounts()` |
| PHP | `$client->organization->serviceAccounts` |
| Rust | `client.organization().service_accounts()` |

Calls made through any of these need an OAuth access token with the `org:admin` scope, because the endpoints do not accept Admin API keys.